**Domain proof and homepage under invoiced billing**

Proving a domain is the publishing step in which a Linked billing developer adds a DNS record for the domain of the app's homepage. An organization with invoiced billing, one that Anthropic invoices for API usage and that buys no prepaid credits, is exempt. It proves no domain, and its app can be published without a homepage. Linked billing is a feature of Claude Platform OAuth, which is in beta.